"Start focused, then expand" is a best practice for Claude projects, the self-contained workspaces in the Claude apps that have their own chats, knowledge bases and instructions. It means beginning with one specific use case, such as a client account hub or an event planning workspace, and not trying to create a single project for everything. More content can always be added to the project as the work goes on.